While reviewing a design for a scheduling bot, a QA tester named Dele assumes every message will run through all the date functions in a fixed order, and he wonders what sequence to test for.

An agent built with Claude has no single sequence: Claude is given tools and calls the ones each request needs. The datetime example in Claude Academy's Vertex AI course has tools to get the current time, add a duration to a date and create a reminder, and the calls vary by request:

- "What's the time?" uses `get_current_datetime` alone.
- "What day of the week is it in 11 days?" chains `get_current_datetime` and then `add_duration_to_datetime`.
- "Set a reminder to go to the gym next Wednesday" uses all three in sequence, ending with `set_reminder`.
- A reminder for March 21, 2030 at 8AM calls only `set_reminder`.

Dele's tests should expect a different chain per request type.